**Scenario analysis: reading the last block of a Claude response that ran out of room**

A research agent on Claude Mythos 5.2 uses progress updates, a Claude API beta in which the model writes short notes as `thinking` blocks. Normally an update sits in a fixed spot: after any reasoning block, directly ahead of the `tool_use` or `server_tool_use` block it introduces, as a separate block with its own signature.

One response breaks that pattern. It stops on `model_context_window_exceeded` just after a tool call, and its final block is an update with no tool call behind it. That block stands in for the work Claude did not finish. The same thing can happen on `max_tokens` or `stop_sequence`, shortly after either a tool call or a tool result. With Resumable Messages turned on, no such block is added.

What the stand-in contains follows the thinking `display` value:

| `display` | Text of the final block |
|---|---|
| `"omitted"` | Empty |
| `"updates"` (needs the `thinking-display-updates-2026-08-18` beta) | `This part of the response was interrupted before it finished.` |
| `"summarized"` | The identical sentence |
| `"titles"` | That sentence plus a newline |

To continue, the agent returns the assistant message exactly as received, stand-in included. It then adds a `user` message holding a `tool_result` for every `tool_use` block in that assistant message.

The ordinary updates earlier in the message go back too. Their visible text is just a summary, usually a sentence or two but of no guaranteed length, while the returned block hands Claude the complete note.